Long-lived Claude Code tokens, whether created by `claude setup-token` or supplied through `CLAUDE_CODE_OAUTH_TOKEN`, are unable to open a Remote Control session for your phone or browser. To switch to a login that can, first delete `CLAUDE_CODE_OAUTH_TOKEN` from wherever it's defined, which may be the shell environment or the settings file's `env` block. Next sign in with `claude auth login`, and finish by restarting Claude Code. Trying Remote Control with one of these tokens produces the error "Remote Control requires a full-scope login token".